**I learn best by taking apart something that already works. Are there finished, real-world Claude skills I can copy from?**

Anthropic's Complete Guide to Building Skills for Claude points to three sets of full, production-ready skills. Document Skills handle PDF, DOCX, PPTX and XLSX creation. Example Skills demonstrate various workflow patterns. The Partner Skills Directory shows skills from partners such as Asana, Atlassian, Canva, Figma, Sentry, Zapier and more. The guide invites readers to clone these, modify them for their own use case and treat them as templates. It also says that the repositories stay up to date and contain additional examples beyond those the guide covers.